Non-owner members of Claude Team plans and non-Admin members of Console organizations get support by chatting with Fin, Anthropic's AI support agent. Human specialist support is not directly available for these seat types. If Fin can't find a resolution and the issue needs to go to the human team of specialists, the account's Primary Owner, Owner or Console Admin can reach out on the member's behalf.